A refused collector address stops trace and log export in Claude for M365, the Claude add-ins for Excel, PowerPoint, Word, and Outlook. From the time the add-in loads an `otlp_endpoint` value it refuses until a corrected address takes effect, it sends no traces or logs to your OpenTelemetry collector or to Anthropic, and it does not send the headers you configured. Metrics and usage events that go to Anthropic are unaffected. They report that an address was refused but do not include the address.